Writing confirmation text for a cleanup dialog, a developer at a language-learning company needs to tell admins precisely what vanishes when they remove a claude.ai conversation full of practice drafts.

The Compliance API's Delete chat endpoint, for Claude Enterprise organizations with the `delete:compliance_user_data` scope, removes the chat, its messages and any files attached to those messages. The chat cannot be restored, and list responses no longer include it. That differs from a user deleting a chat in claude.ai, after which the API still lists it with `deleted_at` populated.

One more line belongs in the dialog for chats in the unified Claude experience, where a chat can continue in a session in the cloud. Delete chat also deletes the cloud sessions that were started for the chat. Sessions that those sessions went on to start are not deleted.